A museum's audio-guide service generated exhibit descriptions through the Claude API for months without a code change. One morning every call fails, and the logs show HTTP status 404 with the error type `not_found_error`. The developer starts by checking the network.

The model name in the request also deserves a look. When Anthropic retires a Claude model, it is no longer available and requests to it fail. On the Claude API, the Messages API reports this as a 404 `not_found_error`.

To confirm the cause, the developer compares the model ID in the service's code with the status table on Anthropic's model deprecations page. If the model is listed as Retired, resending the same request will not help. The fix is to change the service to the retired model's recommended replacement or to another model listed as Active.